A wedding-venue chain has Claude working with connected tools. Its developer sketched a table with one approve-or-reject row for every action Claude proposes, and he wants each decision made before the action runs.

The timing he wants comes from the `tool_call` event of Inference hooks, a Claude Enterprise feature, but the table needs reshaping. The event fires when Claude's response contains tool calls, before any of them runs. The organization's AI security server, the HTTPS service that answers allow or deny, returns one verdict that covers all the tool calls in that response. A response with three tool calls gets a single decision.

Two settings must be on. **Validate tool calls** is required for `tool_call` to fire at all, and the event also needs **Check prompts and tool calls**, which is on by default.